**An example event loop for Claude Managed Agents in Rust calls `approve` and `run_custom_tool`. Which module of the SDK do I import those from?**

You write both yourself; they are not imports. When streaming a session's events over SSE (server-sent events) with the Rust SDK's beta API, `approve` decides whether a tool call that paused for approval may proceed, and `run_custom_tool` executes one of your custom tools. Each takes the tool's name and its input as a `serde_json::Value`, so run `cargo add serde_json`. Skeletons that fit the loop look like this:

```rust
fn approve(name: &str, input: &serde_json::Value) -> bool {
    false // ask a person, or apply your own rule
}

fn run_custom_tool(name: &str, input: &serde_json::Value) -> String {
    todo!()
}
```

The loop turns the boolean into an allow or deny confirmation, and sends the string back as the custom tool result.